**"No sign-in" on a Claude custom connector: who gets to use it?**

Anyone with access to the server URL can use the connector. **No sign-in** is one of the choices for how people connect in Claude's **Add custom connector** dialog, which links Claude to a remote Model Context Protocol (MCP) server by its URL. Users don't go through the server's OAuth flow, and the **OAuth client** setting doesn't appear when you choose it.

If you want each user to authenticate before using the connector, choose **OAuth** (labeled **Sign in now** in some forms of the dialog). Custom connectors can reach unverified services, and Claude can access and perform actions within them, so review the security and privacy guidance before adding one.